**Check effective settings**

**Check effective settings** sits at the bottom of the Claude Code Managed settings page on claude.ai. Searching for a member there shows which configuration that person would receive. It is meant for testing group configurations, the per-group form of server-managed settings on Enterprise plans (not yet available with HIPAA enabled). Look up three kinds of people: one member from each group, a member of several groups, and a member who matches no group configuration.